**Q: Where does my practice-setting answer end up in the ip-legal profile, and does it switch anything on or off?**

The ip-legal plugin's `cold-start-interview` skill (Anthropic's claude-for-legal repository) stores it on a `**Practice setting:**` line in the `## Company profile` section of the practice profile, the `CLAUDE.md` file that the interview writes. The same answer shapes the approval matrix in your enforcement posture.

It also controls matter workspaces. Private-practice settings get them enabled, which the skill expresses as `## Matter workspaces` → `Enabled: ✓`. For in-house users, the skill tells Claude to leave matter workspaces off.